Priya leads a small engineering team at a tutoring company. One service handles finished class recordings, another handles staff accounts, and her developers keep a test server whose traffic should stay away from the live system. She wonders whether every Zoom notification has to land at one address.

It does not. The Zoom plugin (partner-built/zoom-plugin in Anthropic's knowledge-work-plugins repository) has a webhooks subscriptions reference, and it says multiple webhook subscriptions can be created. A subscription pairs an HTTPS endpoint URL with a list of Zoom events to send there. The reference gives four reasons to have several: sending different events to different endpoints, separating production and development endpoints, organizing by event type, and routing events to different microservices. Priya could point `recording.completed` at the recording service, `user.created` at the accounts service, and keep a separate subscription for the test server.